Before a ski resort's snow-report writer goes live, its Go developer lists what can go wrong: a wrong model name, too many requests, some other refusal from the Claude API, or a dropped mountain uplink. One handler in the Claude API Go SDK covers the whole list:

```go
_, err := client.Messages.New(ctx, params)
if err != nil {
    var apierr *anthropic.Error
    if errors.As(err, &apierr) {
        switch apierr.StatusCode {
        case 404:
            // bad model ID / resource
        case 429:
            // back off and retry
        default:
            // other API error - apierr.StatusCode, apierr.RequestID
        }
    } else {
        // transport-level error
    }
}
```

`*anthropic.Error` is the single type that the Go SDK returns for all non-2xx responses, so the `switch` sorts API failures by status. The dropped uplink lands in `else`, for example as a `*url.Error` wrapping a `*net.OpError`. A 429 from a monthly spend cap should not be retried.